**Code review: a change meant to switch off dynamic workflows**

The pull request targets a Claude Managed Agents agent (beta) whose `multiagent` block has type `multiagent_20261001`. Dynamic workflows let the agent write a workflow and start a run of many agents, and the author wants to take that ability away. The proposed `agents.update()` body is:

```json
{
  "multiagent": {
    "type": "multiagent_20261001",
    "workflows": null
  }
}
```

**Blocking: `null` doesn't disable anything.** In this update, `null` means "go back to the default", and the default for `workflows` is enabled. The reset also reaches every key nested inside `workflows`, so stored settings there return to their defaults as well. Send the disabled type instead:

```json
{
  "multiagent": {
    "type": "multiagent_20261001",
    "workflows": {"type": "disabled"}
  }
}
```

Workflows then remain off until a later update turns them on.

**Fine as written: the other keys are left out.** The agent already has the `multiagent_20261001` type, so the update merges into the stored block one level at a time, and omitted keys hold their values. Both objects in the corrected body carry a `type`, which every object needs. Lists follow a different rule: a future update that sends `predefined_agents` replaces the stored list and doesn't append to it.

**Please fix the description.** It says that the change stops runs in sessions that are already open. A session takes its copy of the workflows setting at creation, so editing the agent afterward has no effect on it. Sessions created after the update pick up the disabled setting, and earlier ones keep the setting that they started with.